Having left accounting for carpentry, Walt wants to clear away the saved overviews of his old Claude habits and start fresh.

Those overviews are Claude's monthly recaps, found on the Reflect page for Free, Pro, Max and Ultra plans. To delete them:

1. Open the recap. On the web or Claude Desktop, go to **Settings > Wellbeing** and select "View" under **Reflect** (**Settings > Reflect** in the older Settings layout). On iOS or Android, tap "Reflect" in Settings.
2. Select "Delete stored reflections," the last item on the page.
3. Select "Delete."

This removes the stored recaps of the account Walt is using, for all periods and on all his devices, so one pass is enough. The deletion can't be undone. In some cases, a recap can stay stored for longer.